"An impressive creative range" is the quality that Figma's Chief Design Officer singled out when describing how one Anthropic model produces complex, interactive apps and prototypes. The setting was Figma Make, Figma's product for going from a prompt or an existing design to working software, and the model was Claude Opus 4.6. The executive who made the claim was Loredana Crisan, and Anthropic quotes her in its case study on Figma.